# What a PostToolUse hook receives in Claude Code

Claude Code fires the `PostToolUse` hook event immediately after a tool completes successfully. In the main conversation, hooks from managed settings also run after some failed calls. A command hook reads JSON on stdin; an HTTP hook gets it as the POST body. Here is the input for a `Write` call:

```json
{
  "session_id": "abc123",
  "transcript_path": "/Users/.../.claude/projects/.../00893aaf-19fa-41d2-8238-13269b9b3ca0.jsonl",
  "cwd": "/Users/...",
  "permission_mode": "default",
  "hook_event_name": "PostToolUse",
  "tool_name": "Write",
  "tool_input": {
    "file_path": "/path/to/file.txt",
    "content": "file content"
  },
  "tool_response": {
    "filePath": "/path/to/file.txt",
    "type": "create"
  },
  "tool_use_id": "toolu_01ABC123...",
  "duration_ms": 12
}
```

Both sides of the call are present. `tool_input` holds the arguments sent to the tool, and `tool_response` holds what came back. Their exact schemas depend on the tool. When the call failed, `tool_response` is a string containing the error text. Calls to an MCP tool add an `mcp_server` object to the input.

`duration_ms` is optional. It measures the tool's execution in milliseconds and leaves out time spent in permission prompts and in `PreToolUse` hooks.

All of this describes something that is already done. The file is written, the command has executed, and any network request has been sent. OpenTelemetry tool spans can also capture the original output before the hook runs. Stopping or changing a call ahead of execution is the job of a `PreToolUse` hook.

A `PostToolUse` hook can still inform what happens next. One way is to return `additionalContext`, a string that Claude Code adds to Claude's context alongside the tool result.